An automated code review on Claude Managed Agents splits into defining the reviewer and then pointing it at the code. With cURL and an existing environment, that means `POST /v1/agents` for the model, system prompt and tools, followed by `POST /v1/sessions` for the agent reference, environment, `async_tools`, title and repo.

```bash
HEADERS=(
  -H "Content-Type: application/json"
  -H "x-api-key: $ANTHROPIC_API_KEY"
  -H "anthropic-version: 2026-10-21"
  -H "anthropic-beta: managed-agents-2026-04-01"
)

curl -X POST https://api.anthropic.com/v1/agents "${HEADERS[@]}" -d '{
  "name": "Code Reviewer",
  "model": "claude-opus-5-6",
  "system": "You are a senior code reviewer. Be thorough and constructive.",
  "tools": [{
    "type": "agent_toolset_20260401",
    "default_config": { "permission_policy": { "type": "auto" } },
    "configs": [{ "name": "web_fetch", "enabled": false }, { "name": "web_search", "enabled": false }]
  }]
}'

curl -X POST https://api.anthropic.com/v1/sessions "${HEADERS[@]}" -d '{
  "agent": { "type": "agent", "id": "agent_abc123", "version": 1 },
  "environment_id": "env_abc123",
  "async_tools": { "type": "enabled" },
  "title": "Code review session",
  "resources": [{
    "type": "github_repository",
    "url": "https://github.com/owner/repo",
    "mount_path": "/workspace/repo",
    "authorization_token": "ghp_...",
    "checkout": { "type": "branch", "name": "feature-branch" }
  }]
}'
```

The feature is in the `managed-agents-2026-04-01` beta, and the `auto` permission policy can pause a call for your approval.